Having EFS off in a workspace doesn't rule out every approval error. A platform that offers Enterprise Frontier Safeguards (EFS) to its customers on Claude Platform may see a refusal from its workspace without EFS, and those requests fall under the guidance for customers without EFS. The code that can turn up both there and in a workspace with EFS on is `access_transparency_not_approved`.